Kwame copied a curl command that registers an end customer with Anthropic, changed the host to the AWS one, and left the API key header in place. His shell already holds AWS session credentials.

On Claude Platform on AWS, Create User Profile (a beta endpoint) authenticates with AWS SigV4 request signing instead of a bearer API key. Curl signs the request using his access key and secret, the session token goes in a header, and Anthropic's example also names the workspace:

```bash
curl https://aws-external-anthropic.$AWS_REGION.api.aws/v1/user_profiles \
    -H 'Content-Type: application/json' \
    -H 'anthropic-version: 2026-10-21' \
    --aws-sigv4 "aws:amz:$AWS_REGION:aws-external-anthropic" \
    --user "$AWS_ACCESS_KEY_ID:$AWS_SECRET_ACCESS_KEY" \
    -H "x-amz-security-token: $AWS_SESSION_TOKEN" \
    -H "anthropic-workspace-id: $ANTHROPIC_AWS_WORKSPACE_ID" \
    -d '{"metadata": {}, "name": "Example User"}'
```

Kwame drops the `Authorization: Bearer` line. The region appears twice, in the host and in the signing string.